**I assumed Claude Code channels only feed information in. Is there any way for Claude to answer the person who sent the message?**

Claude can answer if the channel is built for it. Channels, the MCP servers that push outside events into a Claude Code session, come in two forms. A one-way channel forwards alerts, webhooks or monitoring events, and Claude acts on them. A two-way channel does the same forwarding and also exposes a reply tool, which Claude uses to send messages back out. Chat bridges are the usual example of the two-way kind.

For a monitoring feed, one-way is enough. For a conversation, add the reply tool. Channels are a research preview feature, and Team and Enterprise organizations must explicitly enable them.